**Test plan: validating extended thinking requests before they leave the client**

A client library for the Claude API can catch most extended thinking mistakes locally. Extended thinking is the deprecated mode that uses thinking type `"enabled"` and a fixed `budget_tokens`. Interleaving means that Claude also thinks between tool calls. This Python helper encodes the numeric rules:

```python
def budget_is_valid(budget_tokens, max_tokens, interleaving, context_window):
    if max_tokens == 0 or budget_tokens < 1024:
        return False
    if interleaving:
        return budget_tokens <= context_window
    return budget_tokens < max_tokens
```

| Case | `budget_tokens` | `max_tokens` | Interleaving | API result |
| --- | --- | --- | --- | --- |
| Below the floor | 1,000 | 6,000 | No | 400 error |
| At the floor | 1,024 | 6,000 | No | Valid |
| Equal values | 6,000 | 6,000 | No | 400 error |
| Budget above the cap | 9,000 | 6,000 | Yes | Valid if within the context window |
| Zero cap | 2,000 | 0 | Either | 400 error |

The fourth case passes because an interleaved budget is shared by all the thinking blocks of one assistant turn. The fifth case is why cache pre-warming can't be done with extended thinking.

Three checks go beyond numbers. The helper's caller should allow only `auto` or `none` for `tool_choice`. It should flag `temperature`, `top_p` and `top_k`, which are limited while thinking is on. It should also confirm that the request's final assistant turn opens with a thinking block, because otherwise the API serves the request with thinking off. A prefilled response has the same outcome on models that accept prefill.

One assertion doesn't belong in the suite: that thinking stays within the budget. The budget isn't enforced, actual use can land under or over it, and only `max_tokens` is a hard limit.